**The `design` commands of the QuickDesign CLI**

`design` is the QuickDesign CLI group for a user's saved creatives. Its commands go directly to PostgREST with the user JWT and RLS (row-level security), and they require `QUICKDESIGN_SUPABASE_ANON_KEY`. `list` shows designs most recent first, `get` returns the full row, and `download` saves the design's image or video to disk. `delete` is a soft delete that sets `isArchived = true`.

```
list [--limit] [--offset] [--category] [--assets-only] [--archived]
get <id>
delete <id>
download <id> -o <path>
```